The agent's printout of a dynamic workflow in Claude Managed Agents (beta) is regenerated from the agent's own context at the moment of asking. Nothing stored by the platform is being replayed, which makes the text a copy and not a record, and whoever receives it should be told so. The available check is to compare its phase names with those in the same run's `workflow_run.created` event. That event cuts names to 64 characters, so a longer printed name is compared with the shortened form in mind.